**`request completed` on every cluster or host**

`request completed`, the line that the tunnel stack's proxy `mcp-proxy` logs for a call to your MCP server, has to show up in every location when a Claude Enterprise MCP tunnel runs on several clusters or hosts. Read the log on each one. Have the member repeat the tool call until all of them contain a new line. There is one exception: if the procedure you are following names the install to test, that install is the one you check.